# Design note: where to monitor and control work in the Claude Code VS Code extension

The extension puts its controls in different places depending on what you want to inspect.

## Across sessions: the Active filter

A session is one saved conversation. In the Activity Bar's sessions list, the **Active** filter (Claude Code v2.1.271 or later) answers the question of which ones are live. It displays sessions that are working, unread, or in need of your input, along with the one in the Claude tab you most recently focused. Turn on its toggle, or, if none is visible, check **Active** in the **Filter by status** menu behind the funnel icon. Any other statuses you check there add their matching sessions to the view.

## Within a session: the agent map

Typing `/tasks` in the prompt box brings up the agent map, a list of that session's subagents and background tasks, a dev server being a typical one. Each row opens a card that shows the activity and lets you stop it.

## Within a turn: Run in background

When Claude is stuck waiting on a command or subagent, look under its entry in the chat panel for **Run in background**. After you click it, Claude proceeds with the turn and is told when the work ends. The action doesn't appear in every case.

## External connections: the `/mcp` dialog

Model Context Protocol (MCP) servers link Claude to external tools, databases, and APIs. Type `/mcp` to sign in to one, reconnect it, or switch it off. Servers saved at local, user, or project scope can be removed there too.